**Comparison: how Claude Fable and Claude Mythos share their system cards**

Claude Fable and Claude Mythos are documented together in most of their system cards, which are Anthropic's detailed documents about Claude models. Laying the versions side by side shows where the pairing holds and where it stops.

| Version | Models covered | Address |
|---|---|---|
| Preview | Claude Mythos Preview only | https://www.anthropic.com/claude-mythos-preview-system-card |
| 5 | Claude Fable 5 and Claude Mythos 5 | https://www.anthropic.com/claude-fable-5-mythos-5-system-card |
| 5.1 | Claude Fable 5.1 and Claude Mythos 5.1 | https://www.anthropic.com/claude-fable-5-1-mythos-5-1-system-card |
| 5.2 | Claude Fable 5.2 and Claude Mythos 5.2 | https://www.anthropic.com/document/claude-fable-5-2-mythos-5-2-system-card |

Counting from the Mythos side gives four cards. Claude Mythos Preview stands alone, and each numbered Mythos model (5, 5.1 and 5.2) appears with the Fable model whose version number matches. From the Fable side the count is three, since the Preview card documents no Fable model. In each shared title, Fable is named first, so someone scanning titles for "Mythos" finds it in second position.

The addresses change form at version 5.2. That card's path starts with `/document/`, which the paths for versions 5 and 5.1 lack. Editing the digits in the 5.1 address therefore does not yield the listed 5.2 address.

These three shared cards are the majority of the five Claude system cards whose titles name a pair of models. The remaining two pair other families: one covers Claude Opus 5.6 and Sonnet 5.6, and the other covers Claude Haiku 3.5 and Sonnet 3.5.